Two years of patches have made Amara's homework-feedback agent hard to change. It was built on the Messages API, so she wrote the code that sends a request to Claude, runs the grading tools, and goes around again. She wonders what would change if she stopped maintaining that part.

Moving to the Claude Agent SDK shifts two jobs. On the Messages API, the developer writes the agent loop (that repeating cycle) and runs her own tools. The Claude Agent SDK provides the agent loop and tool execution instead. One job stays with her: the SDK runs in a process that she operates, so she is still the person running the program. She also gives up some control, since the Messages API offers the most of the three build paths. Having the runtime hosted by Anthropic would mean choosing Claude Managed Agents.